**Why a slow async tool call can end in a 404**

Suppose an async tool call on the Claude Messages API takes several minutes, and the request that finally reports its outcome comes back with a 404 error. One cause is lifetime: the call lasted longer than the server kept the conversation. That server-side copy is a message thread (the beta `thread` request field, header `message-threads-2026-08-12`), and it is short-lived by design. The outcome being reported is what async tools call a late result. Recovery means a replay, in which your code resends the full conversation it has kept.